`hookEventName` in the JSON response of a Claude Code `PreSkillShellCommand` hook (v2.1.332 or later) depends on how the script is used. The event, which fires before shell commands that run while a skill loads, takes responses in the PreToolUse format. If one script serves both `PreToolUse` and `PreSkillShellCommand`, leave the value as `PreToolUse`:

```json
{
  "hookSpecificOutput": {
    "hookEventName": "PreToolUse",
    "permissionDecision": "deny",
    "permissionDecisionReason": "Destructive command blocked by hook"
  }
}
```

A script registered only on the skill event can use `PreSkillShellCommand` as the value.